**I assumed `claude agents` only shows sessions for the folder I'm in, but I see work from other repos. How do I filter it?**

The directory you launch from doesn't filter anything. By default, agent view in Claude Code (research preview) lists every background session you've started in any project, so sessions from different repositories and worktrees sit side by side. Use `--cwd` to limit the list to a single project:

```bash
claude agents --cwd ~/projects/my-app
```

With that flag, only sessions started under `~/projects/my-app` appear. A session that began there and has since moved into a worktree under `~/projects/my-app/.claude/worktrees/` stays in the list.